"I never switched this on," a sales coordinator tells the help desk after finding an unfamiliar skill active in her Claude account. The technician wants to know whether she did it herself or it happened without her.

The Compliance API activity feed separates the two cases. When a skill is turned on for a member automatically, `claude_skill_auto_enabled` is recorded, and its `trigger` field gives the cause, such as another member sharing an eligible skill with her. If that skill is later turned off for her automatically, `claude_skill_auto_disabled` is recorded, with a `reason` field saying why. Her own toggles appear as `claude_skill_enabled` and `claude_skill_disabled`, or as `claude_plugin_enabled` and `claude_plugin_disabled` for a skill that works as a plugin.

```
GET /v1/compliance/activities?activity_types[]=claude_skill_auto_enabled&activity_types[]=claude_skill_enabled&activity_types[]=claude_plugin_enabled
```